A demand letter arrived this morning, and Owen, a paralegal at a retail chain, tries to get a keep-your-records notice drafted before the dispute has been entered in the department's log.

The `legal-hold` skill in the `litigation-legal` plugin of Anthropic's anthropics/claude-for-legal repository stops him with a conflicts gate that it describes as unbypassable. Before issuing, refreshing or releasing a legal hold, the skill tells Claude to look for the matter's slug, its short identifier, in `_log.yaml`. If the slug is missing, Claude is to refuse and send the user to intake:

```
/litigation-legal:matter-intake
```

The skill gives two reasons. Intake is what runs the conflicts check. Intake also writes the `_log.yaml` row, and a hold on an unmanaged matter would have no row against which to track `last_refresh`, `next_refresh` and `released`. Owen runs intake first and then returns to `/legal-hold`.